While drawing an architecture diagram for a recipe assistant, a developer wonders whether instructions added partway through a chat create some stored object on the server that has to be tracked or cleaned up later.

With mid-conversation system messages, they do not. The feature is a request-shape capability of the Claude Messages API: the developer appends a message with `role` `"system"` to `messages`, and that message flows through the standard inference path. Nothing is stored server-side after the response.

Mid-conversation system messages are eligible for zero data retention (ZDR), with the condition that restrictions apply to Covered Models. For the recipe assistant, running on a supported model such as claude-sonnet-5-5, an instruction like "use metric units from here on" is simply one more entry in the request's `messages` array.